Tomás built his company's voice guidelines on Monday. On Thursday he starts a fresh session to draft an outreach email and wonders whether he must paste the guidelines in again.

He does not need to, provided the file was saved. With Tribe AI's Brand Voice plugin for Claude Cowork, `/brand-voice:generate-guidelines` stores its output locally, at `.claude/brand-voice-guidelines.md` in the working folder. The purpose of that local save is that a second command, `/brand-voice:enforce-voice`, can find the guidelines automatically in future sessions. If Tomás had gone ahead on Monday without a working folder, the guidelines would have existed only in that conversation and would not have persisted to Thursday.